**Q: Spotify's engineering team is in the thousands, isn't it? Is there an actual figure?**

Yes, it is in the thousands, and the stated figure was 2,900 engineers. The number comes from Niklas Gustavsson, Spotify's Chief Architect and VP of Engineering, in the "Office Hours with Boris Cherny" interview. Cherny, the creator of Claude Code at Anthropic, remarked that Spotify's engineering organization is very big and asked whether it was thousands of engineers. Gustavsson answered, "Yeah, it's 2,900 engineers." The count describes the organization at the time of that conversation, and it led into Cherny's question about how Spotify measures return on investment.